**An easy omission in code-built PHP tracing**

One line is easy to leave out when wiring OpenTelemetry by hand for Claude API calls through the Anthropic PHP SDK. A configuration assembled in PHP code comes with no propagator, so a chain that only sets the tracer provider registers none. Fill the gap before calling `buildAndRegisterGlobal()` by adding `setPropagator(TraceContextPropagator::getInstance())`.

```php
use OpenTelemetry\API\Trace\Propagation\TraceContextPropagator;
use OpenTelemetry\SDK\Sdk;

Sdk::builder()
    ->setTracerProvider($tracerProvider)
    // Built in code, OpenTelemetry for PHP registers no propagator.
    ->setPropagator(TraceContextPropagator::getInstance())
    ->buildAndRegisterGlobal();
```